Model selection affects Claude's latency, meaning the time spent processing a prompt and generating an output, more directly than most other choices. Anthropic offers a range of models, and they differ in capabilities and performance characteristics. Picking among them means looking at the specific requirements of the use case and choosing the model that best fits its needs for speed and for output quality.